# Change review: a locked group setting in Claude for Government

**Proposal.** A tenant administrator wants everyone in the Analysts directory group to share one list of network hosts and one set of **Organization instructions**, whichever organization they belong to. The plan is to set both as tenant-wide group settings in Config and lock them, so that lower levels can't change them.

**Comment 1: confirm that the group is available.** A directory group is one that the identity provider has pushed to Claude for Government over SCIM. Analysts can be chosen in the scope bar, the part of the Config page that says whose settings are being edited, only after that push has happened.

**Comment 2: the hosts lock does what is intended.** People covered by the Analysts settings get the locked list even where their organization saved a different one. Organizations can't set their own value for Analysts while the lock is in place. Other members of those organizations see no change.

**Comment 3: remove Organization instructions from the plan.** That setting can be set for the tenant or an organization but not at either group level. The same holds for **Organization Analytics connector**, **Analytics API** and **Tenant usage keys**, and for any setting that only a tenant administrator can set.

**Comment 4: "everyone" overstates the reach.** A group lock doesn't pin anyone to the group's settings. If an analyst also belongs to a higher-priority group that has any configuration, that group's settings apply to the analyst and the Analysts lock doesn't.

**Outcome.** The hosts lock is approved, with overlapping memberships to be checked first.